An MCP server's tool list can be held fixed across Claude API requests by sending back the record of it that a response supplied. This became possible in beta on September 22, 2026, together with defining an MCP toolset inside a `tool_addition` block of a mid-conversation system message. Both beta headers are needed: `inline-tools-2026-09-15`, plus `mcp-client-2026-09-15` for the MCP connector. The record of each server's fetched tools is the `mcp_tool_listing` block.